**Q: I'm curious what happened back at people's companies after these workshops. What did Infomedia do following the Birmingham stop?**

After the Birmingham workshop of Anthropic's Claude SMB Tour, Carrie Rollwagen, an SVP at the 35-person web firm Infomedia, built a two-hour internal Claude training. As of Anthropic's September 10, 2026 article about the tour, the training had filled four times. The article's author, Lina Ochman, Anthropic's Head of U.S. SMB, reported that it moved staff from administrative work into creative roles without shrinking the team. Ochman included Rollwagen's story under her lesson that small business owners want to learn from their peers.